Users in Australia are able to report concerns about how Anthropic, the company behind Claude, complies with the Digital Industry Standard. The Claude Help Center gives the full name together with a shorter form, with the letters DIS standing in. Anyone searching the Help Center for the reporting route will therefore see the Digital Industry Standard written as the "DIS Standard".